The Questions & Help part of the Claude Cookbooks issue guidelines sorts usage questions by type. For API/SDK questions, the Claude Documentation at docs.claude.com is the first place to check. General help belongs in the Discord community at anthropic.com/discord. A problem with a specific cookbook should be opened as an issue in anthropics/claude-cookbooks that references the notebook concerned.